**Q: I'm fairly new to Claude and deciding whether to watch "Opus 5.5 for Work". My impression is that it goes beyond a model comparison and gets into using it day to day. Have I understood that correctly?**

You have. Anthropic's on-demand webinar "Opus 5.5 for Work" does include the comparison, covering the improvements of Claude Opus 5.5 over Opus 5.0. It also covers how to use Opus 5.5 as a "daily driver", meaning the model a person relies on for regular work. A further topic is how to set ambitious goals with Claude. The featured speakers are three Anthropic staff: Amelia Pedone (Customer Success), Nathan Wu (Applied AI) and Nicholas Lin (Head of Product for Financial Services).